Anthropic's page for the webinar "Best Practices: Claude for Excel and Claude for PowerPoint" states that Claude "can now open, edit, and pass context between Excel and PowerPoint." The example it gives is moving a chart directly into a presentation without the usual copy-paste friction. Under the topic "How to work across apps," the on-demand session shows how to use this capability as part of an end-to-end workflow.